Running `git reset --hard` inside what looks like an isolated worktree would hit the main checkout if that directory's git metadata leads back there. This can come from a `core.worktree` redirect that sends the working tree to the main checkout, or from a `.git` file aimed at the main repository's own `.git` directory. Claude Code checks for this before using a directory as a session's or subagent's separate checkout. It is the most common reason behind the error `Refusing to use <path> as an isolation worktree`.